Lena reviews outside code before her team builds on it. Her usual complaint about sample projects is that she changes one line and has no way of knowing what broke, so she ends up writing throwaway scripts to check behavior.

For the email-agent demo in the anthropics/claude-agent-sdk-demos repository, version 1.0.0, dated 2025-08-01, reported its own checks. The release included a test suite built with Jest, the testing framework the project set up. It contained unit tests for the functionality of `EmailSearcher`, the TypeScript class in this IMAP email search project. It also included test coverage reporting and a continuous integration setup. In her review notes, Lena records those four items: Jest suite, `EmailSearcher` unit tests, coverage reporting and continuous integration.